**When both models' reasoning becomes readable**

A Claude conversation that includes a refusal can hold reasoning from two models: the one that declined and the one that took over. The model that took over can't use the decliner's thinking, since no permitted fallback model can read it. Reading both is possible in the other direction, when the conversation moves back to the model originally requested on Claude Platform. One carve-out applies. Some model pairs work only on certain cloud platforms, which Anthropic's Preserved thinking documentation lists, and those pairs fall outside this rule.